**A customer passed your approved criteria: what to write down and set**

Once you've tested an end customer (a customer of your Claude-based product) against zero data retention (ZDR) eligibility criteria that Anthropic signed off on in writing, keep a record of the check. It should capture the criteria used, the date and the outcome. When you mark a customer who met those criteria as eligible on Claude Platform, the type to set is `policy`.